To call Claude in Amazon Bedrock as an IAM Identity Center role, the AWS CLI needs saved sign-in settings, called a profile. Naming it `default` lets later commands run without specifying a profile. A working setup pairs that name with Region `us-east-1` (US East, N. Virginia) and output format `json`. Before those final questions, you supply a session name like `my-sso`, your admin's start URL and IAM Identity Center Region, and the scope `sso:account:access`, then sign in by browser and choose the account and role. One command walks through all of it:

```bash
aws configure sso
```